**Service plugins and helper plugins in claude-tag-plugins compared**

The anthropics/claude-tag-plugins repository on GitHub, which extends the Claude Tag agent (@claude), contains service plugins that connect to one SaaS service each. Its README also identifies two helper plugins, claude-tag-data-viz and claude-tag-troubleshoot, which use the same `skills/<name>/` layout but hold different content.

| Kind | Purpose | Contents |
|---|---|---|
| Service plugin | Connects the agent to one service | A `.claude-plugin/plugin.json` manifest and a `skills/<service>-api/` folder |
| claude-tag-data-viz | Composes polished charts from tabular data | A Python charting kit in place of curl scripts |
| claude-tag-troubleshoot | Configures and debugs @Claude agents | A slash command plus two documentation-only skills |

Inside a service plugin's `skills/<service>-api/` folder, `SKILL.md` tells how to connect and lists the core operations. The `references/` folder is the full endpoint catalog and gets read on demand. Executable helpers live in `scripts/` where a plugin has them.

The data-warehouse plugins are examples of the service kind. With bigquery the agent can run SQL, list datasets and tables, fetch schemas and manage jobs. With redshift it can run SQL, poll for results and list schemas and tables. The snowflake plugin runs SQL statements, polls and fetches results, and covers warehouses.

The charts from claude-tag-data-viz come out as PNG, SVG or self-contained interactive HTML. The subjects of claude-tag-troubleshoot are agent scopes, profiles, connections and the loading of plugins and skills.